The Primary Owner of a Claude Enterprise organization at a shipping company wants Claude to help in some desktop programs but to stay out of others. She needs to know which controls she has and how far to trust them.

Computer use, the beta feature that lets Claude take screenshots and work in member-approved apps in Claude Desktop, is off by default on Team and Enterprise plans. Anthropic's November 20, 2026 changelog entry says that Owners and Primary Owners can turn it on or off. They can also change the App access lists, which block or allow apps.

Anthropic attaches a plain caveat: "The lists have gaps." She can use the lists to block the programs she has in mind, but they are not a complete barrier. Changes to them can also take about an hour or longer.